The Safety Cases API, part of Anthropic's Compliance API, has beta status on every model. Its Messages API support is in beta for all models on three platforms: the Claude API, Claude Platform on AWS, and Claude Models on Google Cloud (Anthropic managed). Organizations use it to find the Safety Cases that Anthropic sends them, read the flagged messages, and submit a response.